**Handoff note: the documentation agent while I'm away**

You're covering our documentation agent next week. It runs as Managed Agents sessions on Claude Platform on AWS, the Anthropic-operated service that we access with AWS credentials. Here is what is likely to come up.

*A long session isn't progressing.* Check when it last received a user event. On this platform a session can work autonomously for up to 6 hours and then needs reauthentication. To continue it, send any user-role event to the session.

*Someone says the limit is 12 hours.* They're thinking of short-term API keys, which our helper scripts use in place of SigV4 signing. Those last 12 hours at most, and less when a shorter duration was requested or the credential behind them expires sooner. That cap has nothing to do with the 6-hour rule for sessions.

*A request to move the agent to our self-hosted environment.* Please hold it until I'm back. The agent attaches a memory store, and that works normally because its sessions use a cloud environment. Sessions on self-hosted environments can't attach memory stores on Claude Platform on AWS. The attempt is rejected at session create, so the session would never start.

*A new self-hosted worker can't authenticate.* This concerns the other team's agent, which is self-hosted and uses no memory store, but they may ask you. Find out whether they gave the worker a Console-generated environment key. Those keys don't work against the AWS endpoint, and that is the second restriction that comes with self-hosting here.